Most of Henrik's week as a junior bookkeeper goes to transactions coming in from clients' banks and cards. His manager asks him to find out which operations Claude would have available for that work, by exact name. In the Intuit Accountant Suite connector, built for firms handling QuickBooks client books in Claude, these operations are tools whose names begin with `bank_feed_`. They include `bank_feed_categorize`, `bank_feed_get_match_candidates`, `bank_feed_list_transactions`, `bank_feed_list_connections` and `bank_feed_review`. The group also contains `bank_feed_sync`, `bank_feed_run_read`, `bank_feed_check_posting_status` and `bank_feed_delete_excluded`. Further tools for rules and transaction imports carry the same prefix. Henrik can set this list beside what the connector's marketplace listing promises: connecting bank and card accounts, and categorizing and matching transactions as they arrive.